Three builder fields cover the agent side of MCP in Claude Managed Agents (beta) for Java: a server's `name`, its `url`, and the `mcpServerName` that a toolset uses to refer to it. The first two are set on `BetaManagedAgentsUrlMcpServerParams.builder()`, and the third on `BetaManagedAgentsMcpToolsetParams.builder()`. A developer looking for the imports needs just one package of the Anthropic Java SDK, because both classes come from `com.anthropic.models.beta.agents`.

```java
var server = BetaManagedAgentsUrlMcpServerParams.builder()
    .name("github")
    .url("https://api.githubcopilot.com/mcp/")
    .build();
var toolset = BetaManagedAgentsMcpToolsetParams.builder()
    .mcpServerName("github")
    .build();
```